**My lifecycle hook hands git a credential on our self-hosted Claude Code runner. I wrote the hook, and sessions never invoke it themselves, so the credential is safe from them, isn't it?**

That assumption doesn't hold. A Claude Code session can name a credential helper or a filter driver in git config, and a lifecycle hook on the self-hosted runner can end up running that program when it uses git. Code chosen by the session can therefore run as part of your hook's git work. Regard every credential that a hook gives to git as obtainable by a session, including on runners behind the self-hosted Agent Proxy (public beta), and decide what the hook passes to git on that basis.